**Where the Rust MCP client sets its HTTP timeout**

Requests from the Rust tutorial client for the Model Context Protocol (MCP) to the Messages API are limited by a timeout that is attached once, when the HTTP client is created with `reqwest::Client::builder().timeout(REQUEST_TIMEOUT).build()`. The constant is defined as:

```rust
const REQUEST_TIMEOUT: Duration = Duration::from_secs(120);
```

At that moment no MCP server is connected, so `session` is `None`, `tools` is `Vec::new()` and `output_schemas` is `HashMap::new()`. All of this setup happens in the constructor `MCPClient::new`, which returns a `Result<Self>`.